A memory store in Claude Managed Agents (beta) has two size limits. Each individual memory, a text document addressed by a path, is capped at 100 kB, roughly 25k tokens. The store as a whole holds a maximum of 10,000 memories. The recommended layout is many small, focused files instead of a few large ones.